**Just checking: even when the automation recommends a drastic response, a person is still supposed to sign off?**

Correct. Anthropic's Zero Trust for AI agents guide says high-impact responses should require human approval even when automated systems recommend them. This falls under its principle of clear escalation paths for defensive agents, which is meant to keep humans informed and in control. The guide pairs it with a second rule: automated responses should generate alerts so that a human can review them.